A museum educator wants to map out a new guided tour. He has no chat with Claude in progress and wants to begin with a fresh visual board.

Claude Whiteboards, a shared board on which Claude arranges ideas into diagrams, flows, and groups, can be started from the Artifacts tab in three steps:

1. Go to the Artifacts tab. With the new look, open "Library," click "New," and select "More."
2. Select the Whiteboards tile, which is labeled "Whiteboard."
3. Describe what you want to work through, or dictate it into the chat box and send it.

For the third step, the educator describes the galleries and the stories he wants to tell in each. Claude Whiteboards is in beta on Pro, Max, Ultra, Team, and Enterprise plans, and on Enterprise it must first be turned on in Organization settings > Artifacts.